A connection, in the @Claude configuration model described by the `config-guide` skill of the claude-tag-troubleshoot plugin, is an authenticated link to an external service. The guide describes two kinds. OAuth-based connections, such as Google Workspace, take the admin through the provider's consent flow. MCP connections attach an MCP server to sessions. An admin adds a connection to an identity profile under Claude in Slack in the claude.ai admin settings.